**Do mid-conversation system messages work on every Claude model?**

*We run one agent against several Claude models. I plan to move all our post-tool guidance out of `tool_result` content and into system messages inserted partway through the conversation. I assume any model accepts those.*

That assumption doesn't hold: a mid-conversation system message is available only on supported models. Where it is supported, it is a valid way to deliver your instructions outside the `tool_result` content, which is the right goal, since Claude is trained to treat instructions inside tool results as potentially untrusted third-party content. Confirm support for each model your agent calls. For a model that lacks it, use the other route and send the guidance in a `user` turn after the `tool_result` block. In both cases, keep the tool result itself to just the data.